# Comparison: Ways of Giving Claude Code Material to Work With

Claude Code's 1.0 releases improved several routes for bringing files, directories, images and server data into a session. An @-mention is a reference typed with `@`, and MCP servers are servers that provide tools and resources to Claude Code. The table compares each route and the release that changed it.

| Route | What changed | Version |
|---|---|---|
| Additional working directories | The `--add-dir` CLI argument was added | 1.0.18 |
| MCP resources | They could be @-mentioned | 1.0.27 |
| Images | They were resized before upload | 1.0.28 |
| Custom slash commands | They could @-mention files and run bash output | 1.0.30 |
| `/add-dir` command | Tilde (`~`) expansion was supported | 1.0.42 |
| @-mentioned files | Truncation moved from 100 lines to 2000 lines | 1.0.53 |

Two of these changes dealt with size, in opposite directions. Image resizing was introduced to prevent API size limit errors. The @-mention change raised a limit, so a mentioned file was truncated at 2000 lines instead of 100.

The other entries widened where material could come from. The release that made MCP resources mentionable, 1.0.27, also supported Streamable HTTP MCP servers and OAuth for remote MCP servers over SSE and HTTP, and 1.0.35 added MCP OAuth Authorization Server discovery. Custom slash commands in 1.0.30 could additionally enable thinking with thinking keywords. Version 1.0.18 also added streaming input support that did not require the `-p` flag.